Priya runs operations for a small logistics firm and wants an AI helper that can work through a job over many back-and-forth messages. It needs to keep the files it made earlier and remember what was already discussed, and she would prefer not to host the machinery that keeps all of this alive.

Claude Managed Agents fits this need. It is Anthropic's hosted runtime for stateful, tool-using agents. Her developer defines two things once: an agent and a sandboxed environment. The developer then runs them in sessions. A session persists three kinds of state across turns: files, tool state and conversation. A file written in the first turn is still present in a later turn, and the exchange so far carries forward. The definitions of the agent and environment are reused each time a new session is started.